**Q: If `claude-office-snipped-results` gets cleared, do my saved Claude for M365 conversations lose content?**

They don't, because each saved conversation holds its own copy of that content.

Content that an earlier version of the add-in left in this store is deleted when you start a new chat, delete all chats, or open a saved conversation. It is also deleted the first time in a new chat that Claude moves content out of its working context or asks for moved content back. In Excel, PowerPoint, and Word on macOS, the add-in can delete the whole store when the browser profile runs out of storage quota, to make room for conversations.